Thirty students on a robotics team can edit `AGENTS.md`, and their coding helper should see each revision without waiting for Claude to fetch it. Text that a user wouldn't expect Claude to trust belongs only in a `tool_result` block, so the app writes the tool call itself.

Declare a file-reading tool on the first Claude API request, or add it later in a system message, and have your code answer Claude's calls to it. After the next user message, append this pair, with matching ids and nothing between:

```json
[
  {"role": "assistant", "content": [
    {"type": "tool_use", "id": "toolu_app_agents_md_1", "name": "read_file", "input": {"path": "AGENTS.md"}}
  ]},
  {"role": "user", "content": [
    {"type": "tool_result", "tool_use_id": "toolu_app_agents_md_1", "content": "The file's text"}
  ]}
]
```

Claude answers after that. Keep both messages, because changing earlier ones can invalidate thinking on models with preserved thinking, such as Claude Sonnet 5.6. Each new version of the file gets a new pair with a new `id`.